Skill 9, titled "Meta-Framework - Complete Problem Selection Workflow," is a reference file inside the scientific-problem-selection skill of the Bio-Research plugin, which lives in Anthropic's knowledge-work-plugins repository on GitHub. Its path is `bio-research/skills/scientific-problem-selection/references/09-meta-framework.md`. The file describes itself as a meta-skill: it orchestrates Skills 1-8, guiding a user through them in a systematic, iterative way from ideation through execution planning, with literature searches integrated along the route and coherent documentation produced as the work proceeds.